Running agents concurrently isn't worth it if merging their results grows too complex or lowers output quality. Nor does it fit when a team lacks a clear way to resolve contradictory answers, when limits such as API quotas make concurrency inefficient, or when each agent depends on accumulated context or on another agent's work. These are the cases in which Anthropic's article "Common workflow patterns for AI agents—and when to use them" advises against the parallel workflow.